**Size of a first eval set for an Agent Skill**

The initial eval set for an Agent Skill should contain just 2-3 test cases. An eval is a structured evaluation of the skill's output, and each test case pairs a realistic prompt with a description of the expected result. The set stays small at first to avoid over-investing before the first round of results has been seen. More cases can be added later.